`mcp-tunnel-ca` is the common name of the certificate authority (CA) that the Claude Platform MCP tunnels quickstart (research preview) generates with OpenSSL. The command writes an RSA 2048 key to `data/ca.key` and a certificate valid for 3650 days to `data/ca.crt`, with three extensions passed through `-addext`. On macOS and Linux it reads:

```bash
openssl req -x509 -newkey rsa:2048 -nodes \
  -keyout data/ca.key -out data/ca.crt \
  -days 3650 -subj "/CN=mcp-tunnel-ca" \
  -addext "basicConstraints=critical,CA:TRUE" \
  -addext "keyUsage=critical,keyCertSign,cRLSign" \
  -addext "subjectKeyIdentifier=hash"
```